Nadia, a recruiter, wants Claude to work with the tool her hiring team uses. She opens the channel's settings, sees a list of connected tools that lacks the one she needs, and can't add it herself, even though she edited the channel's rules on the same page a minute earlier.

This is expected in Claude Tag. The channel settings page, reached by the Configure link under any Claude reply, lists the channel's connections, but only admins and channel managers can add them. That differs from the channel instructions, which by default anyone in the channel who is a member of the Claude organization can edit.

When something needed on the page is locked, the route is to ask whoever manages Claude Tag for the channel. Nadia should tell that person which connection the hiring channel needs.